An unchanged prompt moved from Claude Haiku 4.5 to Claude Haiku 5.5 registers roughly 30 percent more tokens, even though no word in it is different. The cause is a change in how text is divided into tokens. Claude Haiku 5.5 runs on the newer tokenizer, the one that first appeared with Claude Opus 4.7 and that Claude 4.7 and later models also use.